A craft brewery's ordering agent talks to a distributor through an OAuth app. The distributor re-registers the app and hands over a different client identifier and a different token URL. The developer's plan is to edit the saved login in place, the way a fresh token would be swapped in.

Vault credentials in Claude Managed Agents (beta) do not allow that edit. Four fields are structural and locked once the credential exists: `mcp_server_url`, `secret_name`, `token_endpoint` and `client_id`. Changing any of them means archiving the old credential and creating a new one:

```
POST /v1/vaults/{id}/credentials/{cred_id}/archive
```

Archive first. The key, which is `mcp_server_url` for MCP credentials or `secret_name` for environment variable credentials, must be unique among a vault's active credentials, and a duplicate returns a 409. Archiving purges the secret and frees that key for the replacement.